Can an agent that reads webpages or controls a desktop run on a Mythos or Fable model? It can, with six IDs to choose from. On the Mythos side they are `claude-mythos-5`, `claude-mythos-5-1` and `claude-mythos-5-2`. On the Fable side they are `claude-fable-5`, `claude-fable-5-1` and `claude-fable-5-2`. All of them are supported by the SDK browser and computer toolsets, available in beta in Anthropic's Python and TypeScript SDKs.